Spend is the fourth decision in a Claude Enterprise rollout, made after Structure & Identity, Access, and Governance. It answers where caps sit and who owns the escalation. Caps attach to groups, so the group structure defined earlier determines where they can be placed. The first values are not final, because caps get tuned once usage appears.